Sellers who need Etsy listing text for print on demand items, meaning a title, 13 tags and a product description, can have Claude write it through a marketplace plugin. That plugin appears in the Claude marketplace on claude.com under the name Print on Demand Listings for Etsy, and it covers products like printed shirts, mugs and posters.